**My MCP client asked for prompt change notices, but the acknowledgment doesn't list them. Is the server broken?**

*I sent a `subscriptions/listen` request with `toolsListChanged` and `promptsListChanged`. I assumed the server would echo my whole filter back, yet only `toolsListChanged` showed up. This is Model Context Protocol 2026-07-28.*

That can be correct behavior. In MCP 2026-07-28, the `notifications` field of `notifications/subscriptions/acknowledged` is not an echo of your request. It holds the subset of requested notification types that the server agreed to honor, and it includes only types the server actually supports. When a client asks for an unsupported type, the server omits it from the set. A server with no prompts, for instance, drops `promptsListChanged`. Read the acknowledged `notifications` value to learn which of your requested types were accepted.